**Q: I've archived idle subagent threads plenty of times, including ones stuck on a pending tool call. Since turning on dynamic workflows, I have an idle thread from a run that won't archive. What's different about it?**

Check whether its run is still open. Dynamic workflows in Claude Managed Agents (beta) let an agent start a workflow run for work with many pieces, and the run has its own threads. The general rule is the one you know: an idle thread can be archived, with `requires_action` counting as idle. A workflow run's thread is the exception. It cannot be archived while its run is open, so being idle is not sufficient for these threads.